**Anthropic SDK tracing availability, grouped by provider**

OpenTelemetry tracing with the Anthropic SDK, which produces spans for requests and tool uses, has the status stable everywhere it is offered:

- **Anthropic:** Claude API
- **AWS:** Amazon Bedrock, Amazon Bedrock (bedrock-runtime), Claude Platform on AWS
- **Google Cloud:** Claude Models on Google Cloud (Anthropic managed), Claude Models on Google Cloud (Google managed)
- **Microsoft:** Microsoft Foundry

Each of these seven platforms carries the stable status.